**How does initial setup go with MyChatBot in Claude? I don't want something created under my business name that I haven't looked at.**

With the MyChatBot connector, you begin by pointing Claude at your website. Claude drafts the AI sales agent: its name, its greeting and how it should sell. That draft is shown to you on one card to approve. According to MyChatBot's Claude marketplace listing, "Nothing is created until you say so," which means you see the proposed name, greeting and sales approach before the agent exists. You can also add a chat widget to your site, or connect Telegram, WhatsApp and Instagram with one link each.